Whether a payment belongs in an employee's FLSA regular rate, the rate used to compute overtime, depends on whether it fits one of eight statutory exclusions listed at 29 U.S.C. §207(e)(1)–(8). Gifts, discretionary bonuses, expense reimbursements, premium pay, retirement/insurance contributions, stock options that satisfy §207(e)(8), and profit-sharing plans that satisfy the DOL regulations are examples. Any remuneration for employment that fits none of them goes in, so the hourly wage alone is not the rate. This is how the wage-hour-qa skill, in the employment-legal plugin of Anthropic's claude-for-legal repository, states the rule.